**The work-product header in claude-for-legal cookbooks**

The work-product header is a heading taken from the user's plugin configuration in Anthropic's anthropics/claude-for-legal repository. Each manifest has a headless append (text added to the system prompt) that tells the agent to prepend it. The repository states that, in a normal deployment, everything these managed agents produce is attorney work product. Deployers are told to confirm the header with their legal team first. If the deployment processes material that should not be retained, they should review Anthropic's data retention settings and their own storage retention before turning it on.